A developer committed to the Haiku family who wants early turns summarized and recent ones kept verbatim has exactly one listed model to pick. Platform is no obstacle for that model, because it appears for keep-tail compaction (a Messages API beta) on both Microsoft Foundry hosting options, Anthropic and Azure, on Google Cloud (Google managed), on Claude Platform on AWS, on plain Amazon Bedrock and bedrock-runtime, and on the Claude API itself. The model is Claude Haiku 5.5, with ID `claude-haiku-5-5`.